GitHub and Google services, each marked "when available", and custom OAuth servers are the Model Context Protocol (MCP) servers identified as OAuth-enabled for Claude Code plugin authors. A developer checking whether a service can use Claude Code's automatic OAuth handling finds these three under "Supported Services" in the authentication reference of the plugin-dev toolkit's mcp-integration skill.